**Checklist: can an existing OAuth client library talk to Claude Platform OAuth?**

Before reusing a general-purpose OAuth library against `auth.claude.com`, compare it with the standards that Claude Platform OAuth applies. The service is a beta, so repeat the comparison if its behavior changes.

1. **Authorization code flow.** The flow, the token endpoint at `https://auth.claude.com/v1/oauth/token`, and the error responses follow OAuth 2.0 (RFC 6749). Check that the library tolerates responses in another format, possibly not JSON, which occur during rate limiting or an outage.

2. **PKCE with `S256`.** No authorization request may go without PKCE (RFC 7636), and the method must be `S256`. A library that leaves PKCE off needs it switched on for every request. A missing PKCE challenge produces `invalid_request`.

3. **The `iss` parameter.** Under RFC 9207 (authorization server issuer identification), `auth.claude.com` adds `iss` to every redirect to your app. The library's redirect handling should expect it.

4. **An externally signed client assertion.** The pushed authorization request (PAR), token, and revocation endpoints use JWT client authentication (RFC 7523). The client assertion is a short-lived JWT that your back end sends to authenticate your OAuth app, and your identity provider signs it, not the app. The library must therefore accept a JWT that it didn't create and send it in the request body, not in an HTTP Basic `Authorization` header or a query string. A confidential client has the alternative of sending `client_secret` in the body.

5. **Revocation by ID.** The endpoint `https://auth.claude.com/v1/oauth/revoke` follows token revocation (RFC 7009) but accepts more than tokens. It also takes a connection ID (the record of a link to your app) or a user profile ID (your record for a customer). A library that can send only `token` won't cover `connection_id` or `user_profile_id`.